# Interface Languages in the Claude Web and Desktop Apps

The Claude web and desktop applications can show their interface in more than one language. The setting that controls this is the display language, meaning the language of the app's interface itself.

Eleven options are offered on web and desktop:

1. English
2. French
3. German
4. Hindi
5. Indonesian
6. Italian
7. Japanese
8. Korean
9. Portuguese (Brazilian)
10. Spanish (Latin America)
11. Spanish (Spain)

Two details in this list matter when choosing. Spanish appears twice, once for Latin America and once for Spain, so a Spanish speaker picks between two separate regional entries. Portuguese appears once, and that single entry is the Brazilian variety.

The list describes the interface only and does not limit the conversation. A person can write to Claude in any language regardless of which display language is selected, and Claude carries on the exchange in the language that person is using. Someone who has set the desktop app to German can type a question in Italian and receive an answer in Italian. The same holds for a language that is absent from the eleven options: the interface cannot be switched to it, but chatting in it remains possible.